Claude Haiku 5.5 differs from Claude Haiku 4.5 in eight prompting areas, which Anthropic's guide "Prompting Claude Haiku 5.5" addresses: effort levels, search, JSON output with your own tools, early stopping in long agent prompts, verification on coding tasks, mid-turn user messages, system prompt adherence in chatbots, and safeguard refusals. Read this guide before applying the general prompting techniques to Claude Haiku 5.5.